**Inspecting how an Anthropic vault credential refreshes its access token**

Refreshing the access token of an MCP OAuth credential involves a token endpoint URL, reported in the Sensitive field `token_endpoint`, and an OAuth client ID, reported in `client_id`. The refresh request's OAuth scope is in `scope`, the OAuth resource indicator is in `resource`, and a nested attribute called `token_endpoint_auth` completes the set. For vault credentials that support token refresh, these five read-only values form `auth.mcp_oauth.refresh` in the `anthropic_beta_vault_credential` data source of the public beta Anthropic Terraform provider.

```
auth.mcp_oauth.refresh.token_endpoint
auth.mcp_oauth.refresh.client_id
auth.mcp_oauth.refresh.scope
auth.mcp_oauth.refresh.resource
auth.mcp_oauth.refresh.token_endpoint_auth
```